**What shape should Program.cs have for a small Claude API program?**

*It's been years since I wrote C#. I assume I need a `Program` class with a `Main` method before I can call Claude through the Anthropic C# SDK?*

You can skip that wrapper. A minimal Claude API program in C# is a plain `Program.cs` body: `using` statements first, then top-level statements, which are statements written directly in the file with no enclosing class or method.

```csharp
using System;
using Anthropic;
using Anthropic.Models.Messages;

AnthropicClient client = new();

var message = await client.Messages.Create(new MessageCreateParams
{
    Model = "claude-opus-5-6",
    MaxTokens = 1024,
    Messages = [ new UserMessageParam { Content = "Hello, Claude" } ],
});

Console.WriteLine(message);
```

That is the whole file. It compiles as written inside a project made with `dotnet new console` and `dotnet add package Anthropic`.